Step 1 of the S&P Global funding-digest skill, "Establish Coverage & Period," decides what the digest covers. For a returning user who has already defined sectors or companies to track, Claude checks conversation history and uses that watchlist. A new user is asked for three things: at least one sector (for example "AI, Fintech, Biotech"), optional specific companies, and a time period. The period defaults to the last 7 days, and Claude calculates the exact `start_date` and `end_date` from it.